At an online game studio, the dialogue-writing tool uses Claude Models on Google Cloud (Google managed), while the player support bot uses Claude Models on Google Cloud (Anthropic managed). Both live in the same Google Cloud project. The backend lead wants an approved Anthropic program to reach both, and assumes that the two offerings need separate proof of ownership.

Linking the project is enough. With linked cloud accounts, an organization proves that it administers a cloud account so that its Anthropic programs can apply there. A Google Cloud project link covers both the Anthropic managed and the Google managed platforms in that project. The lead enters the project ID in Anthropic's Verification Portal, a project admin runs a short setup, and the portal checks the result. Each program still needs its own approval and must be offered on the platform. Setting up the Anthropic managed platform after linking calls for a **Refresh**.